On Monday morning, a language school's essay-feedback service stops working, though nobody touched its code. The weekend's only change was a cleanup in which an engineer stripped role grants from every identity that no teammate remembered creating.

One of those identities was the project's service agent. Enabling `claude.googleapis.com`, the service that serves the API for Claude Models on Google Cloud (Anthropic managed), creates a service agent for the Google Cloud project. No teammate creates it by hand, which is why it looked unfamiliar. Its role grants have to remain: removing them stops Claude Models on Google Cloud (Anthropic managed) from working in that project.

The practical rule for future cleanups is to exclude this service agent and leave its grants untouched. The same applies in every other project that calls the API, since each one has `claude.googleapis.com` enabled.